**One of our skills ships a script that the agent runs directly. Will it still be executable in a self-hosted sandbox?**

That depends on who downloads the skill. In Claude Managed Agents (beta), a skill may contain executables for the agent to run directly. The prebuilt self-hosted workers, both the `ant` CLI worker and the SDK workers, keep the executable permissions recorded in the skill bundle when they extract it. If one of those workers fetches your skill, a script marked executable in the bundle stays executable.

When your own code downloads the skills instead, the permissions become your responsibility: set the executable permissions on those files yourself.